An invoice-categorizing service for small accounting firms already sends everything through Python's standard `logging` module, yet its Claude calls add nothing to that stream. The on-call engineer is about to write a wrapper around the client just to see what it is doing.

The Anthropic Python SDK has logging built in, switched on by an environment variable. Setting `ANTHROPIC_LOG` to `debug` or `info` enables it:

```bash
ANTHROPIC_LOG=info python categorize.py
ANTHROPIC_LOG=debug python categorize.py
```

The SDK emits its records via the standard library `logging` module, the same one the service uses for its own messages. Because the switch lives in the environment, the engineer can turn it on for a deployment without changing any `client.messages.create` call or the code that constructs the client.